**Q: Our infrastructure is on AWS. I figured the commerce-agents repo only works against Anthropic's own API, so are we out of luck?**

No, the repository is not tied to one platform. The runtimes in Anthropic's commerce-agents repository accept any `anthropic` client, passed as `client=`. The Agent SDK runtimes work a little differently: they take the platform from the CLI environment.

For the details, read `docs/deployment.md`, which covers GCP Vertex AI, AWS Bedrock, Microsoft Foundry and gateways. AWS Bedrock is the entry that matches your setup. The repository has runtimes for two agents, the shopping agent that a business embeds in its app for customers and the merchant agent that staff use for the back office.